In a car-rental chat widget, the customer's first question vanishes from the screen. The agent answers it correctly, but the question bubble stays blank, because the front end draws the opening messages from whatever the start-conversation call returns.

The widget uses Claude Managed Agents and passes the question in `initial_events`, the list of events sent along with session creation. The create response does not echo those events. Their absence from it is expected and does not signal a loss: each event was validated and persisted before the response came back.

To draw the history from the platform's record, the backend reads the events with `sessions.events.list(session.id)`, using the ID of the session it just created. That listing contains the seeded events along with their server-assigned IDs, which the widget can use as keys for its bubbles.